Turning a photo of a whiteboard into a written summary fits what Claude Sonnet 5.5 does, because the model takes images and text in and sends text out. Its output format is text, so the result is the written summary and not a new image. When an application needs to look up this model's capabilities or limits from code, the interface for that is the Models API.